**Notes that Claude keeps about your corrections**

When you correct Claude or state a preference in Claude Code, that input is the basis for notes Claude writes for its own use. Their usual location is under `~/.claude/projects/`, organized per git repository, and worktrees share them. These notes are called auto memory. Authorship is what separates them from `CLAUDE.md`: you write that instruction file, while Claude writes auto memory.